**Checklist for a webhook receiver under the MCP Events Extension**

In webhook mode of SEP-3415 (MCP Events Extension, created 2026-10-05, Final), a client calls `events/subscribe` with a callback URL, and the server POSTs signed events to it. Signing follows a profile of Standard Webhooks, with the headers `webhook-id`, `webhook-timestamp` and `webhook-signature`. This checklist reflects the accepted design, and the current specification governs.

- **Serve the callback over TLS.** Only `https` URLs are accepted, and a subscribe with any other scheme is rejected. TLS protects both the payloads and `delivery.secret` from eavesdropping.
- **Complete endpoint verification.** Delivery is not activated until the endpoint is verified. The result is cached per `(principal, url)`. Together with subscribe and per-destination rate limits, this stops an attacker from subscribing a victim's URL for reflection or amplification DDoS.
- **Verify the signature first.** Check the per-subscription HMAC, marked `v1,`, before processing anything, so that forged deliveries are refused.
- **Reject stale requests.** `webhook-timestamp` defines a freshness window, and a delivery is rejected after 5 minutes.
- **Deduplicate.** Track `webhook-id` values so that a captured delivery replayed inside the window is recognized. The verification challenge nonce is likewise single-use and short-lived.
- **Plan for rotation.** Each subscription has its own secret, which limits the damage of a leak. The client drives rotation, and a dual-sign grace window covers the changeover.
- **Consider server identity.** A gateway that allowlists known servers relies on optional asymmetric signing, marked `v1a,`, with the public key anchored to the server's trusted origin. Because it is optional, a given server may not offer it.